No hash is available for verifying text that a connector returned and that was saved to a file, and the text itself may be absent from the transcript, for example when the result was too long to show in the conversation. In organizations where Claude passes connector text by file, the `tool_result` in a Compliance API remote session transcript (Claude Enterprise only) holds the file's path with a short preview. When the saved text is included, it follows in one or more final entries, each introduced by `[Text from file <path>]`.